**We have a bunch of Cloud Run workers calling the Claude API. Can I just put a wildcard on the subject in my federation rule so it covers all of our service accounts? Only our own accounts would match, right?**

No, a wildcard reaches well beyond your accounts. A federation rule in Anthropic's Workload Identity Federation decides which Google-signed identity tokens can be exchanged for a Claude API access token. For Google tokens, the subject (`sub`) is an opaque numeric ID with no stable prefix. A `subject_prefix` ending in `*` therefore matches arbitrary service accounts across every Google Cloud project, and any of those accounts could obtain a federated Anthropic token. Put a service account's full numeric ID in `claims.sub` instead.